**Q: mcp-server-fhir login and logout tools: names and arguments?**

Three auth/session tools exist in mcp-server-fhir, the experimental FHIR server in Anthropic's `healthcare` plugin, and all three always prompt:

```
connect({base_url?, client_id?, bearer_token?, scope?})
connect_complete({callback_url})
disconnect()
```

Every field of `connect` is optional, as the question marks show: `base_url`, `client_id`, `bearer_token` and `scope`. Called with no arguments, it reads `FHIR_BASE_URL` and `FHIR_CLIENT_ID` from the environment. The `connect_complete` tool takes a `callback_url`, which is the pasted callback URL used to finish a sign-in in a headless or VM environment. The third tool, `disconnect()`, takes no arguments.